**What qualifies us for the shorter EFS path?**

*Our lead says some platforms get out of the eligibility steps for Enterprise Frontier Safeguards. What has to be true for us to be one of them?*

On Claude Platform, two things have to hold: you answer No to the question about your end users, and you hold the key and bucket. When both are true, a single user profile covers your whole application for Enterprise Frontier Safeguards (EFS), and you skip the eligibility check along with the eligibility mark.

That profile is tied to your setup, so use it only with that key and bucket. It also still needs Anthropic's approval. On a cloud platform, including Claude Platform on AWS, talk to your account team before creating any user profiles.